**The programmatic tool calling loop in Python**

The programmatic tool calling loop for the Claude Messages API passes a `container` argument that starts as `None` and is updated from each response. It exits when `stop_reason` is neither `"tool_use"` nor `"pause_turn"`. Tool results are appended only on `"tool_use"`; on `"pause_turn"` the response is simply sent back. `TOOLS` includes the code execution tool, and `run_tools` is your own function that runs each tool call and returns the results.

```python
messages = [{"role": "user", "content": QUESTION}]
container = None
while True:
    resp = client.messages.create(
        model="claude-sonnet-5", max_tokens=4096,
        tools=TOOLS, messages=messages, container=container,
    )
    if resp.stop_reason not in ("tool_use", "pause_turn"):
        break
    container = resp.container.id
    messages.append({"role": "assistant", "content": resp.content})
    if resp.stop_reason == "tool_use":
        messages.append({"role": "user", "content": run_tools(resp)})
```